**Tool names and fields in the mcp-builder Node/TypeScript v2 guide**

The mcp-builder skill's Node/TypeScript v2 guide names MCP tools in snake_case, with action-oriented names that carry a service prefix. Its examples are `slack_send_message`, `github_create_issue` and `asana_list_tasks`. Every tool gets a `title` (the display name), a `description`, `annotations`, and an `inputSchema` if it takes arguments. The guide's `example_greet` tool has all four:

```typescript
server.registerTool(
  "example_greet",
  {
    title: "Greet",
    description: "Greet someone by name",
    inputSchema: z.object({ name: z.string().describe("Who to greet") }),
    annotations: { readOnlyHint: true }
  },
  async ({ name }) => ({ content: [{ type: "text", text: `Hello, ${name}!` }] })
);
```